Code Review, Claude's reviewer for GitHub pull requests on Team and Enterprise plans, has read-only access to your repository while a review is running. A review doesn't push commits. That limit describes the review itself, and the Claude GitHub App that connects Code Review to the repository is a separate matter: the app holds a broader permission set, which other Claude features share.